Schema-related parsing errors and failed tool calls can arise when developers extract data from images, orchestrate agents or integrate with external APIs. Anthropic says developers can eliminate both by making responses conform to a defined schema, which is what the Claude Developer Platform's structured outputs feature does. Claude Sonnet 4.5 and Claude Opus 4.1 were the first models to support it.